Overnight, the desktop app that Emeka built for a surveying team crashed while an MCP server was processing drone imagery. On relaunch it had forgotten the job entirely, because its identifier lived only in memory.

The MCP Tasks Extension recommends a different design. In SEP-2663 (created 2026-04-27, Final; the current MCP specification is authoritative for changes since), a server can answer `tools/call` with a task identified by a `taskId`, and the client polls it with `tasks/get`. Clients SHOULD persist task IDs to durable storage so that polling can resume after a crash or restart.

Clients also SHOULD keep polling until the task reaches a terminal status or until they invoke `tasks/cancel`. Emeka's app should save each `taskId` to disk as soon as it arrives, reload the saved IDs on startup, and continue calling `tasks/get` for each one.